**Who to ask about Chat and Cowork unified at work**

*On a company Claude plan. Who can tell me whether I'm supposed to have the combined chat and Cowork view?*

Ask an Owner of your organization. On Claude Team and Enterprise plans, the unified Claude experience (chat and Claude Cowork sharing one conversation) is available where **Chat and Cowork unified** is turned on, and an Owner is the person to ask whether it's on for you. Phrase the question about your own account, since accounts on the same plan can differ and, on Enterprise plans, access can depend on your role. Before asking, look at the message box in Claude: if it shows both **Chat** and **Cowork**, the unified experience isn't enabled for you yet.